**Seeing new child threads in a Managed Agents session**

A client watching a session in the Claude API's Managed Agents beta can learn about a new child thread from the parent thread's output stream, where the announcement is written. The new thread's public ID, which begins with `sthr_`, is in `session_thread_id`, and the callable agent running in it is named by `agent_name`. To check whether a workflow run created the thread, read `workflow_run_id`: it identifies the run, and is `null` when the thread came about another way. The event type is `session.thread_created`.